**Q: How does learning-output-style relate to the old output styles, and why not just put the same instructions in CLAUDE.md?**

The README for Anthropic's learning-output-style plugin describes it as the combination of two output styles: the unshipped "Learning" style and the deprecated "Explanatory" style. It delivers them through a SessionStart hook, which injects additional context into every session. On your second question, the README says this SessionStart hook pattern is roughly equivalent to CLAUDE.md, but it gives two differences in the hook's favor: the pattern is more flexible, and it allows for distribution through plugins.